An observability engineer at a telecom company collects telemetry from Claude Desktop installs. The collector's token sits as a fixed value in `otlpHeaders`, and every time it changes he has to push a new configuration to the whole fleet.

For third-party (3P) deployments, Claude Desktop v1.30096.1 (2026-08-13) added two ways to authenticate telemetry exports without static `otlpHeaders`:

- Setting `otlpAuthMode` to `inference-credential` reuses the signed-in user's inference token.
- Pointing `otlpHeadersHelper` at an executable lets that program print the collector headers as JSON.

The first option suits a collector that accepts the token users already have for inference. His collector has its own credential, so he writes a small executable that outputs the required headers as JSON and points `otlpHeadersHelper` at it.